A coding analyst has five diagnosis codes on a request and a policy with its own list of accepted diagnoses. She wonders how the automated review decides which of her codes line up.

In Anthropic's Prior Authorization Review skill (anthropics/healthcare repository), Step 7 of the Intake & Assessment subskill is the Code Alignment Check. It takes the submitted ICD-10 diagnosis codes and the covered codes from the policy details, and compares them as sets:

```python
submitted_codes = icd10_codes
policy_covered_codes = lcd_details['covered_icd10_codes']

# Simple set comparison
covered = set(submitted_codes) & set(policy_covered_codes)
non_covered = set(submitted_codes) - set(policy_covered_codes)
```

The intersection gives the submitted codes that also appear on the policy's list. The difference gives the submitted codes that do not. The ICD-10 details come from Step 2 of the subskill, and `lcd_details` comes from the policy lookup in Step 4.